**Multi-cloud: where can a paused Claude turn be continued?**

*We call Claude on AWS, Google Cloud and Microsoft Foundry. Any gaps for Resumable Messages?*

All three are covered in beta, and the exceptions are on Amazon Bedrock. Resumable Messages, which let a long turn pause and finish later with a resumption token, are offered on the Claude API, Claude Platform on AWS, Claude Models on Google Cloud (the Anthropic managed and the Google managed variants), Microsoft Foundry and Amazon Bedrock.

Bedrock has two limits. The feature isn't available in AWS GovCloud. And on Amazon Bedrock (bedrock-runtime), it works through InvokeModel only, so calls made through Converse can't use it.